**Are Claude API user profiles only for individual people?**

*We resell Claude access to other companies. I assumed user profiles were meant for single end-users, so they don't apply to us, right?*

They do apply. The beta Create User Profile endpoint (`POST /v1/user_profiles`) has an optional `access_type` parameter that says how your platform uses the API for the entity. The default, `application`, means the profile represents an individual end-user of your product. For a company you resell Claude access to, set `passthrough`:

```json
{"access_type": "passthrough"}
```

If you omit the parameter, the profile gets `application`, so resellers should set it explicitly. The returned profile also includes `access_type`, with one exception: the field is absent when you call under the legacy `user-profiles-2026-03-24` beta header.